Priya runs technology for a mid-sized firm that has a deal team, a research desk and a group advising private clients. She wants worked examples of AI agents for that kind of work, so that her developers have something to start from besides a blank file.

Claude for Financial Services, published as the GitHub repository anthropics/financial-services, is built for this. It provides three things: reference agents, skills and data connectors. Its README says they cover the financial-services workflows that Anthropic sees most, which are investment banking, equity research, private equity and wealth management. Priya's deal team falls under investment banking, her research desk under equity research, and her advisers under wealth management. Her developers can begin by reading the repository at `https://github.com/anthropics/financial-services` and matching its agents, skills and connectors to each group's work.